**Formatting coordinates into the `/points` path (C# MCP weather server)**

Two `double` coordinates have to be written into a path of the form `/points/{latitude},{longitude}` before the National Weather Service API can be queried. The C# weather server from the Model Context Protocol (MCP) tutorial wraps the interpolated string in `string.Create` and names the culture explicitly. In its forecast tool, `GetForecast`, the culture chosen is the invariant one, `CultureInfo.InvariantCulture`.

```csharp
var pointUrl = string.Create(CultureInfo.InvariantCulture, $"/points/{latitude},{longitude}");
```